If an MCP server for a plant's system already exists, whether from the vendor or from the community, the remaining work is setup and not engineering. Claude is therefore told to write instructions for the customer's admin and to build nothing else. These two cases are Tier 1 (vendor MCP) and Tier 2 (community MCP) on the access ladder of `custom-connector`, a skill in Anthropic's Claude for Manufacturing plugin. By that skill's own account, admin setup instructions are both its most frequent output and its most valuable one.